**So the frontend-design skill wants real, running code from Claude, not just mockups or design ideas?**

Right. After settling on an aesthetic direction, Claude is told by the frontend-design skill (an example in Anthropic's November 19, 2025 article "How to create Skills: Key steps, limitations, and examples") to implement working code, such as HTML/CSS/JS, React or Vue. That code has to meet four standards. It should be production-grade and functional. It should be visually striking and memorable. It should hold together around a clear aesthetic point of view. Finally, it should be meticulously refined in every detail.